**Q: Reviewing a pull request that handles text, thinking and tool use from Claude's beta Messages endpoint in C#. The author says that covers every block kind. Does it?**

It covers three of 18. In the Anthropic C# SDK, `BetaContentBlock` is the union type for blocks in a `BetaMessage`, and it has a `TryPick*` method for each variant (`TryPickText`, `TryPickCompaction` and so on). The full set, grouped for reading:

- Text and reasoning: `Text`, `Thinking`, `RedactedThinking`
- Tool calls: `ToolUse`, `ServerToolUse`
- Tool results: `WebSearchToolResult`, `WebFetchToolResult`, `AdvisorToolResult`, `CodeExecutionToolResult`, `BashCodeExecutionToolResult`, `TextEditorCodeExecutionToolResult`, `ToolSearchToolResult`
- MCP: `McpToolUse`, `McpToolResult`, `McpToolListing`
- Remaining variants: `ContainerUpload`, `Compaction`, `Fallback`

If the handler gains a `Compaction` branch, it should not show or log that block's content, which can hold secrets.